Two 403 messages from the Claude API point at the owner of the API key. `The organization that sent this request is not allowed from this sandbox.` opens the error for vault or vault credential requests. `This credential's organization is not allowed from this sandbox or network.` opens the error for memory store, memory, or memory version requests. Each means another organization owns the key used by code in a `limited` cloud sandbox of Claude Managed Agents (beta, header `managed-agents-2026-04-01`), and the call should be moved out of the sandbox.